The install script for the Anthropic CLI (`ant`) works on Linux, WSL and macOS. It installs the latest release and needs no sudo.

```sh
curl -fsSL https://platform.claude.com/install/ant.sh | sh
```

Running the same command again upgrades `ant`. To pin a particular version, the command ends with `sh -s X.Y.Z` in place of plain `sh`, where `X.Y.Z` is the version number.